**Q: We use several claude-for-legal plugins. If I update our jurisdictions through `/ip-legal:customize`, the others pick that up too, correct?**

Correct. The customize skill of the ip-legal plugin treats company name, industry, jurisdictions, practice setting and stage as shared-profile values. It tells Claude to write changes to them in the shared file:

```
~/.claude/plugins/config/claude-for-legal/company-profile.md
```

Claude is also told to note the reach of the edit: "This change affects all 12 plugins — any plugin that reads your jurisdiction footprint now sees [new value]." An update to any of those five values made from the IP plugin therefore applies across Anthropic's claude-for-legal plugins.